**Q: I'm taking Claude Academy's AI Fluency Framework Foundations course and "Discernment" keeps coming up. Is that just a fancy word for fact-checking?**

It covers more than fact-checking. In the AI Fluency framework, Discernment is the competency of thoughtfully evaluating three things: what an AI produces, how it produces it, and how it behaves. Checking whether an answer is accurate belongs to the first of these. The second asks you to look at the way the AI reached the answer, and the third asks you to judge its conduct during the interaction with you. A person practicing Discernment with Claude therefore reviews the output, the process behind it and the behavior in the conversation.